Why would an error mention credentials when no secret was sent? A developer at a translation agency wonders this after trying to let Claude reach a file-sharing host. The request only added an allow rule, yet it returned `400` with `credential_host_restricted`.

The Claude Tag API (beta, Claude Enterprise organizations only) uses that code for credential requests and for domain entry requests. A domain entry is a Bundle's rule that allows or blocks hosts. On such a request, the message starts with `match.hosts`:

```text
match.hosts: a network rule of the organization that this API cannot change blocks requests to a host
```

The request tried to allow a host that the organization blocks with an entry that the API can't change. That might be a read-only entry, or an entry in one of the Bundles that the API can't change. Dropping the host or changing the block in claude.ai resolves it.